**How do I tell which feature caused `thread_unsupported_request`?**

Check `error.details.unsupported`, which this 400 error from message threads (Messages API beta, header `message-threads-2026-08-12`) may include. Its values are:

- `context_management`: context management or compaction that threads don't support.
- `cache_control`: more than 4 `cache_control` breakpoints.
- `fallbacks`: the request sets `fallbacks`, which your organization can't use with threads.
- `hipaa`: HIPAA readiness is enabled for the organization.
- `inference_hooks`: the organization has Inference hooks on.

An example `error.details` object:

```json
{"error_code": "thread_unsupported_request", "unsupported": ["cache_control"]}
```

Only one condition is named even when several apply, so fixing it may expose another. The list can also grow; for any value you don't recognize, send the full conversation without `thread`.